A ski resort's operations assistant began with one short procedure for posting lift status. It now also holds long, branching steps for lesson rebooking, rental returns and end-of-season inventory, all in one file. A question about a lift closure brings the whole inventory procedure along with it.

The assistant runs on an Agent Skill. Once Claude loads the Skill's `SKILL.md`, every token in it competes with conversation history and other context, while additional files are read only as needed. Workflows that become large or complicated, with many steps, are candidates for separate files, and `SKILL.md` then tells Claude to read the one that matches the current task:

```markdown
**Lift status?** → Read [lifts.md](lifts.md)
**Lesson rebooking?** → Read [lessons.md](lessons.md)
**Rental returns?** → Read [rentals.md](rentals.md)
**Season inventory?** → Read [inventory.md](inventory.md)
```

Each file links directly from `SKILL.md`, one level deep, because a file referenced from another referenced file might be read only partially.